A reader checking a summary of contract changes should be able to go straight to the clause without hunting for it. For that reason each finding names its section inline, and a provision that covers several sections or was renumbered across amendments lists every reference, as in "Indemnification (§9.1 base; §9.1 restated in Amendment 5)". This requirement is the section reference rule for Mode 1 (summary of all changes) of amendment-history, a skill in the commercial-legal plugin from Anthropic's claude-for-legal repository.